Users of a crossword-construction tool can drag a marker back through the chat to say "the easy part started here." The developer plans to relocate the message that lowered Claude's effort to wherever the marker lands.

That message is a per-message effort change (beta, header `mid-conversation-output-config-2026-07-01`):

```json
{"role": "system", "content": [], "output_config": {"effort": "low"}}
```

Relocating it has a side effect on models with preserved thinking. Moving the message, deleting it, or slotting it in earlier in the conversation invalidates the thinking blocks that follow it. The `prefix_mismatch_behavior` setting governs how the API handles those blocks.

The tool avoids the problem by treating the history as append-only. Each effort message goes after everything already sent and remains there, and a different level is set by adding a new message at the end.